`EnvironmentWorker` is the SDK worker that serves tools from a Claude Managed Agents (beta) self-hosted sandbox. Only the Python, TypeScript and Go SDKs have it. To serve Model Context Protocol (MCP) tools that were declared on the agent as custom tools, connect at startup to the same MCP server those declarations came from. Make that connection once, and keep a single MCP session open for the life of the worker.